**Lab exercise: a Bash script that branches on the inclusion endpoint's status**

In this exercise you request an inclusion proof, the evidence that an Access Transparency event is in your organization's transparency log (beta), from the Compliance API. The key in `ANTHROPIC_COMPLIANCE_ACCESS_KEY` is the one you use for the Activity Feed.

```bash
status=$(curl --fail-with-body -sS -G \
  -o proof.json -w '%{http_code}' \
  "https://api.anthropic.com/v1/compliance/transparency_log/inclusion" \
  --data-urlencode "leaf_index=$1" \
  -H "x-api-key: $ANTHROPIC_COMPLIANCE_ACCESS_KEY" \
  -H "anthropic-version: 2026-10-21")

case "$status" in
  200) echo "proof saved" ;;
  400) echo "bad leaf_index" ;;
  404) echo "position not covered" ;;
esac
```

The `-G` flag keeps the request a GET and moves the `--data-urlencode` value into the query string. Once your log exists, try three inputs.

1. **`-3` or `abc`.** Expect `400`. The required `leaf_index` must be an integer that is zero or greater, and leaving it out earns the same status. The endpoint's other parameter, the string `organization_id`, is optional, so the script omits it.
2. **The `transparency_log_leaf_index` of an event just served by the feed.** You may get a proof or a `404`. A `404` here is temporary. The latest checkpoint (the log's signed statement of its size and root hash) has not reached that position, a covering one follows shortly, and a retry after a short delay is the right move.
3. **A large number that the feed never served.** Expect `404` again, with no assurance that any checkpoint will ever cover it.

*Question:* can the script separate the last two cases from the response alone? It cannot, because the response does not state which situation applies. Only your knowledge of where the index came from tells you whether waiting makes sense.